**Can I request the connector review while my OAuth app is still in Testing?**

**Answer:** Usually you wait. In the signing in with Claude beta, Anthropic reviews a connector before turning on its **Continue with Claude** dialog box. You normally request that review once the OAuth app used by your live server meets three conditions: its status is **Active**, **Who can link** reads **Any Claude user**, and it has no other review open. A connector request that you submitted earlier counts as an open review.

With a status of **Testing**, publish the app for review first. If the app is limited to your organization, open it to other people. Move on to the connector request once both the status and **Who can link** show those values.